A museum's collections team runs a cleanup job that asks for approval before removing Claude's "deny" rules but removes "permit" rules automatically, on the theory that taking away a permission can only tighten things.

That theory fails for Claude Tag domain entries. Deleting either kind, allow or block, can widen Claude's access, because the environment (the sandbox that Claude works in) might allow requests that the entry stopped. An allow entry with default settings permits only `GET`, `HEAD`, and `OPTIONS`, and Agent Proxy, Claude Tag's network layer, refuses unmatched requests to that host. Once the entry is gone and nothing else matches, Agent Proxy follows the environment's network access setting, which might let a `POST` through.

The job should send allow-entry deletions through the same approval step. It calls the Claude Tag API, which is in beta and available to Claude Enterprise organizations only.